**The resolved-address check in Anthropic Sandbox Runtime (srt): fixed denied ranges**

The resolved-address check is the step in which srt's network proxy resolves an allowed hostname and drops any answer found in a denied set before dialing. That set includes loopback (`127.0.0.0/8`, `::1`), unspecified addresses (`0.0.0.0/8`, `::`), link-local (`169.254.0.0/16`, `fe80::/10`), multicast (`224.0.0.0/4`, `ff00::/8`) and broadcast. It also holds the cloud instance-metadata and platform endpoints that live outside link-local space: `100.100.100.200`, `168.63.129.16`, `192.0.0.192`, `fd00:ec2::/32`, `fd20:ce::254`, `fd00:c1::a9fe:a9fe` and `fd00:42::42`.